A hospitality group's Global Administrator, Yusuf, gets a message: staff want Claude to work with their mail and files, and his sign-off is needed. He worries that this means handling a request per employee, and that he needs a Claude login of his own.

Neither is the case. A Microsoft Entra Global Administrator approves the Microsoft 365 connector once for the tenant, the group's organization in Microsoft Entra. There are three routes:

- With a Claude account, he can approve it from Claude.
- Without one, he can approve it in Microsoft Entra.
- If an Owner sent him a link from Claude, he opens it, signs in, reviews the permissions, and accepts.

The approval can cover permissions to change content, so the group should choose what Claude can do as soon as Yusuf has approved.